The `/v1/compliance/groups` path in Anthropic's Compliance API is the root for compliance groups, and it has three GET operations. "List Compliance Groups" lists the groups. "Get Compliance Group" fetches one group by its `{group_id}`. "List Compliance Group Members" lists the members of the group that `{group_id}` names.

```http
GET /v1/compliance/groups
GET /v1/compliance/groups/{group_id}
GET /v1/compliance/groups/{group_id}/members
```